Productive, the agency management platform, exposes its sales CRM (customer relationship management) records to Claude through its marketplace connector. Under the heading "Sales CRM", the listing says the connector can access and update four things: the deals pipeline, companies, contacts and proposals held in the user's Productive workspace.